**`role` on remote session transcript entries**

`role` is set on every entry returned by the Claude Compliance API's Retrieve remote session messages endpoint, and it takes one of three values: `user`, `assistant` or `control`. The value `control` marks a control event, such as a permission request, an answer to a permission request, or a request about a tool call on the user's own computer. A `control` entry is not limited to control events and can hold other content blocks too.